What differentiated Sentry's product was the handoff between the diagnosis made by its debugging agent, Seer, and the coding agent that writes the fix; generic agent infrastructure did not. To keep its effort on the developer experience around that handoff, Sentry wanted an agent runtime that was secure and fully managed. Sentry's Indragie Karunaratne gave this as the reason the company picked Claude Managed Agents.